**The Read tool's "PARTIAL view" notice in Claude Code**

The Read tool, which Claude Code uses to read files, changed how it handles oversized files in version 2.1.145. When a whole-file read exceeds the token limit, the tool returns a truncated first page together with a "PARTIAL view" notice. Before this improvement, the same read ended in a hard error.